`DeletedSkill` and `DeletedSkillVersion` join `Skill` and `SkillVersion` as the complete set of response types in the Claude Skills API, the API for managing Agent Skills, when no beta header is sent. These four replace the beta scheme. Under `skills-2025-10-02`, each operation has a type of its own, with `CreateSkillResponse` and `GetSkillResponse` as two examples.